The AI Fluency courses at Claude Academy teach mindsets and mental models for working with AI. Their content is meant to hold up as models and features change. Three courses appear under the heading "Develop AI Fluency": "AI Fluency: Framework and foundations", "AI capabilities and limitations", and "Building effective human-agent teams", the last of which is in beta.